**409 Conflict from the Compliance API. What is conflicting with what?**

Your request conflicts with the current state of the resource that it targets. On the Claude Compliance API, 409 is not a status to retry as it stands: the state has to change first. Resolve the conflict and then send the request again. Detaching child resources is one example of such a resolution.

That sets it apart from 429 Too Many Requests, where the remedy is to wait for the seconds in `retry-after`, and from transient errors such as 502 or 503, where exponential backoff generally applies. Route 409 responses to a step that fixes the resource's state rather than to your automatic retry loop.